**Personal connectors and other people in the thread**

Personal connectors, meaning those on a person's own claude.ai account, serve only that person's tasks when Claude Tag uses them in a Slack channel. If someone else makes a request to Claude in the task's thread, it runs with the channel's own access, the access an admin applied. Claude Tag is designed to take direction from the person whose task it is, and to treat what others post in the thread as information for the task and not as instructions.